Maren has just watched Claude scaffold her first agent project and wonders whether anything beyond her own eyes will check that it was set up properly. She used the `/new-sdk-app` command from the Agent SDK Development Plugin (agent-sdk-dev) in the anthropics/claude-plugins-official repository, which creates new Claude Agent SDK applications.

That command includes a dedicated check. After all files are created and dependencies are installed, it tells Claude to launch a verifier agent, whose purpose is to validate that the application is properly configured and ready for use. The choice of agent follows the project's language:

- TypeScript projects: `agent-sdk-verifier-ts`
- Python projects: `agent-sdk-verifier-py`

Maren chose Python, so the instruction for her project is to launch `agent-sdk-verifier-py`. A colleague who picked TypeScript would get `agent-sdk-verifier-ts` at the same point in the process.